An account executive has his calendar, his file drive and his customer accounts connected for his own use. Before asking for help in a busy Slack channel, he has two questions: which of these can Claude reach for him, and could a coworker in the same channel make Claude pull from them too?

According to Anthropic's Claude changelog of September 24, 2026, Claude Tag (beta) can use a user's own connectors, "like your calendar, your drive, or your accounts in the CRM," for a request that the user makes in a Slack channel. All three of the executive's examples are named. On his second question the changelog is direct: "Nobody else can use them." His connectors serve his requests only, so a colleague's request in that channel cannot use his calendar, drive or CRM accounts.